`/alts-brief`, the alternative-investments skill in Anthropic's Claude for Financial Advisors plugin, reports recent activity, meaning capital calls and distributions, over a lookback window. By default the window runs from the last brief, or covers the trailing 12 months when the brief is the first one. If it is unclear which default applies, the skill has Claude use the trailing 12 months, state that choice where the activity is reported, and put the question in the brief's close. The brief is not held back while waiting for the answer.